Imagine a PHP application that decodes Claude's JSON reply with `json_decode()` and prints the fields of a sales lead. Its author declared `name` first and `demo_requested` last in the schema, and now wonders how the ordering of properties is handled. The application uses structured outputs on the Claude API, which tie Claude's response to a JSON schema supplied with the request. The author's question belongs to the structured outputs schema rules, which treat it under the heading of property order.